A freelance web developer spots a broken step in a demo from the GitHub repository anthropics/claude-code-playground, fixes it locally, and wonders whether to send the fix back. The repository's CONTRIBUTING.md advises against expecting a merge: "We're not accepting outside contributions yet." The stated reason is that the repository is a playground the Anthropic DevRel team shares as-is, and the team does not have the capacity to review outside changes.

In practice, a pull request from outside Anthropic may be closed without review. Acceptance is not ruled out entirely, though. If the team does accept an outside pull request, the CLA check, which concerns the Contributor License Agreement, asks the contributor to sign first. The developer can submit the fix, but should know that nobody may look at it.